Connectors are the integrations through which Claude for Financial Services links directly to financial data providers. Two providers reachable this way are Daloopa, which supplies financial data on public companies, and Morningstar, which supplies investment research. With these Connectors, a user can pull financial data straight into an analysis in Claude and does not need to switch between platforms.